**My guess is that forking a Claude message thread is the cheap option because the server already has the history, while rebuilding from `params` re-uploads everything. Correct?**

That guess is wrong on the upload. With the SDK helper for message threads (beta, Messages API), forking and starting a new thread from the helper's `params` both send the whole conversation in a new create request.

The real difference concerns earlier reasoning. A fork keeps the `thinking` and `redacted_thinking` blocks. With `params`, you can remove those blocks from `messages` before creating the new thread. That matters when `system` or `tools` change, because on models such as Claude Opus 5.6 and Claude Sonnet 5.6 the old blocks become invalid and the create request can return a 400. Removing them means the model answers without that earlier reasoning.